A product manager files a feature request on GitHub, watches a team admin approve it, and then sees nothing happen for a few minutes. He asks the operator whether the coding agent is broken.

A short wait fits the architecture of the archived anthropics/riv2025-long-horizon-coding-agent-demo repository, built for AWS re:Invent 2025. Approval takes the form of a 🚀 reaction on the issue. A GitHub Actions workflow, `issue-poller.yml`, runs as a cron job every 5 minutes and picks up approved issues. It triggers a second workflow, `agent-builder.yml`, which is started by `workflow_dispatch`. That workflow checks approval, acquires a lock and uses `invoke_agent.py` to invoke the Bedrock AgentCore Runtime, where the agent's container runs, in the AWS region `us-east-1`.